A loaner laptop is due back on Friday, and the intern who built a thrift shop's price-tag describer on it plans to remove her Claude sign-in first. Her shell still has a variable that routes API traffic through a caching proxy she tried weeks ago.

With Anthropic's `ant` CLI, the safe sign-out removes that variable for the one command:

```sh
env -u ANTHROPIC_BASE_URL ant auth logout         # active profile's tokens
env -u ANTHROPIC_BASE_URL ant auth logout --all   # every profile
```

A profile is the saved login that `ant auth login` creates. Logging out deletes the active profile's tokens, and `--all` deletes every profile. From `ant` 2.9.0, logout also revokes the tokens, at the profile's saved `base_url` or else at `ANTHROPIC_BASE_URL`. Without `env -u`, a proxy or gateway named in that variable gets the tokens. PowerShell has no `env` and needs a different form.